Picture a federation rule with `"token_lifetime_seconds": 600` and a GitHub Actions job that calls the Claude API for an hour through Workload Identity Federation (WIF). The Anthropic SDK has to refresh its access token along the way, while a GitHub JWT expires about 5 minutes after it is issued. Repeating the OIDC fetch step at intervals, or running it in a background loop, keeps a current JWT on disk. This works because each refresh rereads the path in `ANTHROPIC_IDENTITY_TOKEN_FILE`.